`"type": "bundle_plugins"` marks the JSON response to both a read and an update of a Claude Tag Bundle's plugins. A Bundle loads plugins into Claude's Slack sessions. The object also holds `bundle_id` and the `plugin_ids` array:

```json
{
  "type": "bundle_plugins",
  "bundle_id": "capp_011CZkZjLP1cWxj5EtMmdgbq",
  "plugin_ids": ["plugin_01Hq3vX8kZcN2mB7pR4tY9wL"]
}
```

An ID in the array doesn't prove that the plugin loads, because deleted plugins and other non-loading ones can be listed. The Claude Tag API is a beta for Claude Enterprise organizations only.